With `Cross-matter context:` set to `on` in the practice-level CLAUDE.md, the corporate-legal plugin in Anthropic's claude-for-legal repository permits reading across matter folders under one condition. The matter-workspace skill allows it only when the user explicitly asks, as in the request "compare our position on liability caps across the last five vendor matters". Turning the flag on leaves the default loading behavior unchanged: a skill loads only the active matter unless the user requests a cross-matter view.